**The AWS MCP Server: what it is and how access works**

The AWS MCP Server is a managed server that gives agents access to AWS through MCP, the Model Context Protocol. In the Claude marketplace it is listed as "AWS MCP", with the description "Give agents secure access to AWS via MCP".

What an agent can do with the server falls into two groups, separated by whether the agent has to authenticate. The first group is open. An agent can search AWS documentation and retrieve service information without authentication. The second group has three activities: executing AWS API calls, running Python scripts in a sandboxed environment, and following curated skills. For these, the agent authenticates through the user's existing IAM credentials. IAM is AWS Identity and Access Management.

The two groups are not served from separate places. All capabilities of the AWS MCP Server are available through a single endpoint, so the agent that looks up documentation and the agent that runs a Python script reach the server in the same place. That endpoint comes with CloudWatch metrics and with access controls based on IAM.

A second AWS service covers the record of activity. CloudTrail logs all API calls made through the AWS MCP Server, and the stated purpose of this logging is audit visibility. CloudWatch and CloudTrail therefore have different jobs here: the first supplies metrics, and the second logs the API calls.